`organization_uuid` and `organization_id` both appear on an Anthropic Compliance API Security posture activity, and the Open Cybersecurity Schema Framework (OCSF) 1.6.0 mapping sends them to separate places. The first is copied unchanged to `metadata.tenant_uid`. The second is copied unchanged to `unmapped.organization_id`, inside the object that holds fields with no OCSF attribute.

```json
{
  "metadata": { "tenant_uid": "91012d09-e48b-438e-a489-1bebfd8fa6f9" },
  "unmapped": { "organization_id": "org_01JuY4bkwkH1x4PodBJaWmh2" }
}
```